A physiotherapist wants to share five desk stretches as a swipeable set of Instagram slides. Her last attempt crammed three ideas onto one slide, and the edges of the text were cut off once it went live.

The `carousel-post` skill in the Saypage plugin for Claude is meant for this job. As described in the plugin's marketplace listing, it plans and builds an Instagram carousel, meaning a multi-slide post, with a set structure: a cover that makes people swipe, one point per slide, a summary worth saving and one ask. For her, that means a cover, one stretch on each slide, a recap and a single request to the reader. The skill also checks each slide's crop with Saypage's post preview before publishing, which is the step where cut-off text can be spotted.